The Admin API, which manages an Anthropic organization programmatically, is reduced to four endpoint groups on Claude Platform on AWS. Workspaces work there, as do external keys for CMEK (customer-managed encryption keys), telemetry destinations, and usage and cost analytics (a beta API). The rest is unavailable on that platform: members, workspace members, invites, API keys, rate-limit reports, and the legacy usage and cost reports.